Someone creating an API key in the Claude Console may find that Never cannot be selected as the expiration, and that the preset and custom durations stop at an upper limit. That is how the Console behaves when the person's organization has a maximum expiration policy. The upper limit on the durations is the policy maximum.